# Design note: a promotion step for a Claude Enterprise plugin pipeline

**Context.** A release pipeline uploads versions of an organization-owned plugin and promotes approved ones with the Plugins API's `POST /v1/organizations/plugins/{plugin_id}`, which sets `served_version_id`, the version members receive. The API serves Claude Enterprise organizations without HIPAA readiness enabled. Content scanning is on, and colleagues also edit the plugin in claude.ai.

**Rejected: re-sending the current version every run.** It seems harmless. On a plugin that is already pinned (held at a chosen version) with no version waiting, such a request alters no field and logs no event. Yet it sets the pin through the API, invisibly. After that, a save in claude.ai leaves the served version where it is until someone chooses a version in claude.ai or a publish into the plugin goes through, and the plugin is still pinned afterward. The request is also useless as a health check, because in this case the version's scan is not examined.

**Rejected: promoting without regard to waiting versions.** A successful change cancels any wait. A version that was awaiting its content scan remains stored, but it will be served only when someone selects it. The pipeline therefore tells editors when it promotes.

**Adopted.** The step sends the request only when the target differs from the current `served_version_id`, and handles these refusals:

| Response | Meaning | Pipeline action |
| --- | --- | --- |
| `409 scan_pending` or `400 scan_failed` | With scanning on, members cannot be served this version | Leave it unpromoted and report it |
| `404` | The ID is not a version of this plugin | Fail the run and reread the version list |
| `403` | The plugin is member-owned | Fail the run; the step targets organization-owned plugins |